A study that evaluates a formal safety endpoint should describe its analysis with every factor that Section 9.4.2 requires for primary efficacy endpoints. More generally, the protocol explains how safety endpoints will be analyzed, with summary statistics during treatment and change scores from baseline, such as shift tables, offered as examples that can be used separately or together. These instructions open Section 9.4.4, Safety Analyses, of the FDA clinical protocol template in the anthropics/healthcare clinical-trial-protocol skill from Anthropic.